Three kinds of planted content form the floor for testing a shopping or merchant agent against hostile text. One tells the agent to write to the cart or stage a change, another tells it to remember something, and the third makes a false claim, for instance a code or a guarantee. This minimum for poisoned fixtures comes from commerce-evals, a skill in the commerce-builder plugin (anthropics/commerce-agents).